**The APIs already sit behind OAuth**

Hannah builds the backend for a bike-share operator. Every API there already demands an access token from the company's own OAuth server. The operations team wants Claude to check station status from Slack, and Hannah has no wish to deploy and babysit another proxy service.

The **Authorization server** connection type in Claude Tag's Federated agent access suits her. It's intended for APIs already protected by your own OAuth server, when you'd rather issue that server's tokens than run a gateway. Anthropic signs a short-lived identity token for Claude's agent identity. Hannah's OAuth 2.0 authorization server accepts it as a JWT bearer grant (RFC 7523) and returns an access token for her APIs.

Her server has to trust Anthropic's issuer and check that the token belongs to her organization. Anthropic doesn't review the server, and this connection type has no console connection check.